**Where the API key should go**

Rafael's automated deploy check has to query his log service, which requires a key. His first idea is to paste the key in as a variable in the cloud environment his teammates also use.

That would expose it. A cloud environment holds the network access, variables and setup script that a Claude Code cloud scheduled task runs with, and its environment variables are visible to anyone who uses the environment. In an Anthropic-hosted environment, keys for the APIs Claude calls during a run should be stored as network secrets instead.

Rafael saves the log service key as a network secret and keeps environment variables for values his teammates may read. One exception matters: some requests never get a network secret, so he checks that his log service call isn't one of them. Cloud scheduled tasks in Claude Code are in research preview.